**Clear attestation: control, permission and confirmation**

**Clear attestation** appears in a control's details on the Security posture page in claude.ai, inside the actions menu at the end of the attestation's line. Some attestations show a button with a trash icon in place of that menu, for example an ended attestation on an automatic control or an information-only control. Any member who can attest on the page can use it. The page asks for confirmation, and the clear then deletes the attestation's comment irreversibly.